The data-visualization skill in Anthropic's Data Analyst plugin, found in the GitHub repository anthropics/knowledge-work-plugins, tells Claude never to rely on color alone to distinguish data series. Its color-blindness guidance asks for a second visual cue on top of hue. The skill names three options: pattern fills, different line styles (solid, dashed, dotted), or direct labels.